Suppose a team running Claude Fable 5.2 finds three habits that invalidate earlier `thinking` blocks: a timestamp in the system prompt, rolling truncation, and a pinned document rewritten every turn. The timestamp is a tier 1 cause, while the other two are tier 3. Lost reasoning decides the order between truncation and the pinned document because they sit in the same group, but it is not the first thing compared across all three. Claude API preserved-thinking migration ranks by severity tier first, then by reasoning lost within a tier.